**Retrospective: an art-supply store's pilot, adapted without the plugin**

Our team forked Claude for commerce, Anthropic's open-source reference implementation of a shopping agent and a merchant agent, and adapted the shopping agent by hand instead of using its Claude Code plugin. These are the notes from the pilot.

**What we kept small.** The shopping agent reaches a store's systems through one backend interface. A pilot can implement search and product details and stub everything else, so those two parts were the only ones we wrote over real services.

**What the manual route involved.** It had three pieces of work. We implemented the backend interface over our services. We used the configuration flags to switch off systems we don't have, which removed their tools and their prompt lines. Finally we set the brand name, the assistant name, and the voice.

**What we should have read sooner.** Our paints come in several tube sizes, and we debated how to model that before finding that the repository's backend guide walks through products with options. The same guide handles identity and credentials, ordered flows, and checkout hand-off, the last of which we need once the stubs are replaced.

**A decision we deferred.** We hadn't settled on a runtime path, so we used the Claude API, which serves all three: Messages API, Claude Agent SDK, and Claude Managed Agents. Our platform group would like calls to pass through its own gateway. That option comes with the Messages API and Agent SDK runtimes, so adopting it would narrow the choice to those two.